**"Scope not authorized" in Zoom Team Chat apps**

"Scope not authorized" means that a required scope is missing from a Zoom app's configuration, according to the Team Chat troubleshooting guide of the Zoom plugin for Claude in Anthropic's knowledge-work-plugins repository. To fix it, the developer opens Zoom Marketplace → Your App → Scopes and adds the missing scope, for example `chat_message:write`. One more step follows the configuration change: users must re-authorize the app.